The file `quickstart.py` in the Claude API quickstart creates an `anthropic.Anthropic()` client from the Anthropic Python SDK and calls `client.messages.create` on it, with no `await`. Its keyword arguments are `model="claude-opus-5-6"`, `max_tokens=1000` and a `messages` list with one user entry. The command `python quickstart.py` prints `block.text` for each block of `message.content` whose `type` equals `"text"`.

```python
import anthropic

client = anthropic.Anthropic()

message = client.messages.create(
    model="claude-opus-5-6",
    max_tokens=1000,
    messages=[
        {
            "role": "user",
            "content": "What should I search for to find the latest developments in renewable energy?",
        }
    ],
)

for block in message.content:
    if block.type == "text":
        print(block.text)
```